**FAQ: setting up a first memory store in Claude Managed Agents**

*My agent forgets a customer's preferred report format between sessions. Which feature addresses that?*
A memory store. It is persistent memory that belongs to the workspace and survives across sessions.

*How do I make one?*
Send `POST /v1/memory_stores` (CreateMemoryStore) with a `name`, `description` and `metadata`. A `GET` on that same collection path is ListMemoryStores, which accepts `include_archived`, `created_at_gte` and `created_at_lte`.

*How does a session get access to it?*
Put this entry in the `resources[]` array of the request that creates the session:

```json
{"type": "memory_store", "memory_store_id": "<id of the store>"}
```

*Can I add the store once the session is already running?*
No. Session creation is the only moment at which a memory store can be attached, so create the store first.

*What goes inside a store?*
Memories. Each memory is a single text document of at most 100KB, and the memories of a store are reached under `/v1/memory_stores/{memory_store_id}/memories`. Longer material has to be split across several memories.

*Where do I inspect or change the store itself, as opposed to its memories?*
Use `/v1/memory_stores/{memory_store_id}` for both. `GET` (GetMemoryStore) returns the store's details and `POST` (UpdateMemoryStore) changes the store.

*Is this a beta API?*
Yes. Memory store endpoints take `anthropic-beta: agent-memory-2026-07-22`, not the `managed-agents-2026-04-01` header that sessions and agents use. The SDK sets the right one for `client.beta.memory_stores.*` calls, and a memory store request that carries both headers returns a 400.